**Briefing: The Claude API Endpoints That Address a Single Tunnel Certificate**

*Scope.* Within the Claude API's beta organization endpoints, the MCP tunnels documentation includes a Tunnel Certificates group. Its operations create, list, get and archive tunnel certificates. This briefing concerns get and archive, the two whose paths identify one particular certificate.

*Status.* All four Tunnel Certificates operations carry the label "Deprecated", and that includes both endpoints described below.

*Get Tunnel Certificate.* This operation uses the GET method. Its path has two placeholders, `{tunnel_id}` for the tunnel and `{certificate_id}` for the certificate:

```
GET /v1/organizations/tunnels/{tunnel_id}/certificates/{certificate_id}
```

*Archive Tunnel Certificate.* Archiving takes the same two placeholders, adds the segment `archive` to the end of the path, and uses POST:

```
POST /v1/organizations/tunnels/{tunnel_id}/certificates/{certificate_id}/archive
```

*How the two differ.* The method changes from GET to POST, and the path gains one final segment. Everything up to and including `{certificate_id}` is the same in both, so the archive path is the get path with `/archive` appended. In each case the tunnel's identifier comes first and the certificate's identifier comes second, separated by the fixed segment `certificates`.